Some apps need a new ID token for a user who already signed in, without another trip through Claude's sign-in and approval page. Sign in with Claude, still a beta service, covers that need with a refresh, and the credential that makes it possible is the refresh token. The token is tied to a sign-in connection. Ending the connection is open to two parties: the user, and the developer of the app.